Elections from the membership fill both the worker councils and the board of directors at the National Domestic Workers Alliance, so a member has to run in order to represent the broader group of workers on a council. The organization's Co-founder and President says that domestic workers elected from its affiliates are her bosses, and that a no from them on AI would mean no AI. That leader is Ai-jen Poo.